`session_thread_id` on an `agent.tool_use` event in Claude Managed Agents (beta, Claude API) marks a cross-posted event. When the field is set, the event came from a subagent's thread and was posted to the primary thread's stream to surface the subagent's permission request. On a thread's own events the field is empty. It is informational only: the server uses `tool_use_id` to route the matching `user.tool_confirmation` or `user.tool_result`, so a client does not send `session_thread_id` back.